# Exercise: predict how `ant apply .` reads these files

`ant apply` (`ant` CLI 1.30.0 or later) turns files into Claude API resources. While walking a directory, it assigns each file a kind from the first rule that matches: a top-level `type` field, then the immediate parent directory (`agents/`, `environments/`, `memory_stores/`, `deployments/`, `vaults/`), then a file name beginning with the kind. Predict each outcome before reading the answer.

1. **`config/environment_staging.md`.** It is an environment, by the file-name rule.
2. **`deployments/environment_staging.md`.** It is a deployment, because the directory rule is tried before the name.
3. **`config/vault_staging.yaml`, with no `type`.** It is skipped. Vault names are exempt from the name rule, since other tools call their secrets files `vault.yml`. Moving it to `vaults/` or adding `type: vault` makes it a vault (CLI 1.34.0 or later).
4. **`README.md` and CI configuration.** They are skipped, as no rule matches.
5. **`ant apply notes.md`, naming an unmatched file.** A named Markdown file is treated as an agent. Naming an unmatched YAML or JSON file is an error.

The last two questions use this frontmatter from `agents/reviewer.md`:

```yaml
tools:
  - type: agent_toolset_20260401
  - ./tools/*.json
skills:
  - ../skills/*
```

6. **What does `./tools/*.json` do?** It names tool files, not resources. The contents of each match, a single tool or a list of tools, are inserted at that position in `tools`. They sit in `agents/tools/` because the command refuses to insert a file that it would also read as an agent.
7. **What if `skills/` holds a README, or is empty?** The glob takes every skill and skips the README. A glob with no matches is an error.